**Self-test: attachments in a hillclimb `report.html` (state schema v2)**

In a hillclimb eval report, an `Attachment` points to an artifact and has the shape `{ kind?, ref, alt? }`. Predict the outcome for each `attachments` entry on an `Example` (one eval case), then check the answers.

```json
[
  { "ref": "inputs/logo.svg" },
  { "kind": "html", "ref": "inputs/landing.html" },
  { "kind": "pdf", "ref": "inputs/catalog.pdf" },
  { "kind": "file", "ref": "inputs/brief.docx", "alt": "Project brief" }
]
```

Assume `catalog.pdf` is 6 MB and the other files are a few kilobytes.

**1. Is the first entry valid without `kind`?** Yes. The kind is inferred from `ref` when omitted. The possible values are `"image"`, `"svg"`, `"html"`, `"pdf"`, `"json"`, `"text"`, `"code"`, `"file"` and `"url"`. Images and SVGs render inline.

**2. How does the landing page appear?** In a sandboxed, scrollable iframe.

**3. Does the catalog get the browser's native PDF viewer?** That scrollable embed is how `pdf` renders, but size intervenes here. Paths under 2 MB are inlined as `data:` at build time, and larger files become a download chip, so this 6 MB file is offered as a download.

**4. What happens to the brief?** The `file` kind, which covers docx, pptx and anything else, shows as a download/open chip, as does `url`. Had it been `json`, `text` or `code`, it would appear in a `<pre>`.

**5. What are the paths relative to?** The flow root. A `ref` may also be a `data:` URI or a URL.

**6. Where do these appear, and can they be hidden?** An `Example`'s attachments are input artifacts, displayed above the first user turn of the transcript view. All kinds have a Hide/Show toggle.